While an agent builds a household budget from exported bank statements, the app prints its narration so that users know it hasn't frozen. Since the agent moved to Claude Opus 5.5 on Claude Managed Agents (beta), long stretches pass with no narration, although the final budget is fine.

On some models, such as Claude Opus 5.5, longer text that the agent writes between tool calls might not reach the client. The stream delivers an `agent.thinking` event, which has no text, instead of an `agent.message` event. Code that prints only `agent.message` content shows nothing, and reading `agent.thinking` can't recover the words.

For an app that shows these updates to users, the fix is in the prompt: tell the agent to keep each one to a short sentence. For example, add to the system prompt: "Between tool calls, keep each progress update to one short sentence."